**Where the model picker's contents come from in Claude Desktop on 3P**

When users of Claude Desktop on third-party (3P) open the model picker in the Claude or Code tab, what they see reflects their administrator's configuration. The set of available models, the starting model and starting effort level for a new conversation, and the range of effort levels a user can select all come from it. An administrator who wants to change any of these opens the in-app configuration window and edits the keys grouped under **Models**.